**Listing service accounts from a terminal**

To print an organization's service accounts from a shell, first put an `org:admin`-scoped OAuth access token in the environment variable that the command reads. The variable's name suggests a key, but Admin API keys do not work as the Bearer credential for this request. With the token in place, this curl command reaches the Claude API operation List Service Accounts:

```bash
curl https://api.anthropic.com/v1/organizations/service_accounts \
    -H 'anthropic-version: 2026-10-21' \
    -H "Authorization: Bearer $ANTHROPIC_API_KEY"
```